**From finding a time to booking it**

An executive assistant asks Claude when three directors are free, then switches to Outlook to create the meeting, shift a conflicting one and answer a pile of invitations. Her IT team asks which permission would let Claude finish the job.

The answer is `Calendars.ReadWrite`. In Claude's Microsoft 365 connector, all four calendar write tools require it, and they're exposed when the organization enables write tools. `outlook_create_event` adds a calendar event, `outlook_update_event` changes an existing one, and `outlook_delete_event` removes one. `outlook_respond_to_event` answers an invitation by accepting, declining or tentatively accepting.

Searching events with `outlook_calendar_search` uses a different permission, `Calendars.Read`, which is why looking things up doesn't cover booking them.